An open-source maintainer notices that a loosely worded `@claude` comment kept Claude going back and forth for a long time. The run used GitHub Actions minutes and tokens, and she wants a ceiling on how many rounds any single job can take.

The Claude Code GitHub Action, which runs Claude Code in a repository's workflows, offers that ceiling through the `--max-turns` argument. It limits the number of conversation turns. The argument goes in `claude_args`, the input that passes CLI arguments to Claude Code:

```yaml
- uses: anthropics/claude-code-action@v1
  with:
    claude_args: "--max-turns 5"
```

With this line, a run is limited to five turns. Capping iterations is one way to lower both the minutes and the tokens a run consumes. Writing more specific requests also helps, because Claude then needs fewer turns to finish.